**My screenshots are half the resolution of my monitor. Clicks work now, but should `cursor_position` report real screen pixels?**

No, it should report screenshot pixels. A driver for the SDK computer toolset (beta, Python and TypeScript) whose screenshots differ in size from the display converts in both directions, with two helpers of your own:

```python
SCREENSHOT_SIZE = (1280, 720)
DISPLAY_SIZE = (2560, 1440)

def to_display(coordinate: list[int]) -> tuple[int, int]:
    x, y = coordinate
    width, height = SCREENSHOT_SIZE
    # First raise ToolError if the point is outside the screenshot.
    return x * DISPLAY_SIZE[0] // width, y * DISPLAY_SIZE[1] // height

def to_screenshot(x: int, y: int) -> tuple[int, int]:
    width, height = DISPLAY_SIZE
    return x * SCREENSHOT_SIZE[0] // width, y * SCREENSHOT_SIZE[1] // height
```

Run `to_display()` on every `coordinate` and `start_coordinate` before acting, and run `to_screenshot()` on the position `cursor_position` reports. A `zoom` `region` gets scaled by the same factor. The TypeScript counterparts are `toDisplay()` and `toScreenshot()`.